**Timeline: the research behind "Deploying AI from pilot to production"**

Two pieces of Accenture research and one Anthropic article, all from 2026, form the background to a guide on moving enterprise AI out of the pilot stage.

**July 2026: Pulse of Change.** Accenture's report of this name found that sustained, enterprise-wide impact with AI initiatives had been achieved by only 23% of C-suite leaders, by their own reporting. Anthropic later used the figure to argue that success in a pilot is no guarantee of success in deploying AI to the rest of an organization.

**September 2026: Tokenomics.** This Accenture research looked at accountability for AI. It found that 42% of organizations had no single owner responsible for AI costs and outcomes and relied on accountability shared between IT and finance.

**September 14, 2026: the article.** Anthropic published "Deploying AI from pilot to production" as a Perspectives piece for the Claude Enterprise product, citing both findings. The article presents a guide, written with Accenture, that covers seven considerations for taking enterprise AI from pilot to production and the decisions that leadership needs to make along the way.

**The guide's own sequence**

The guide is itself organized by time. Its seven considerations are meant to be settled in chronological order, across three stages of an AI program:

1. Before the pilot begins
2. During the pilot phase
3. In production